**"Show all comments" in Claude Slides and Claude Design**

"Show all comments" displays every comment on a deck or a design in a single list. It is a choice under "More comment options," the button next to "Comment" in the header of the artifact panel beside your conversation. In the list, press Return (labeled Enter on Windows keyboards) on a row to move to that comment. Claude Docs works differently: in a doc, the header's comment button itself shows or hides the list of all comments.